**Decision guide: directory listing or custom connector for an embedded site**

You have an MCP App in Claude, served by a remote MCP server, and you want its view (one rendered instance of the app's UI) to load your website in an `<iframe>`. Claude has to allow the site's origin first, and it uses different rules for the two kinds of connector. A directory connector is listed in the Connectors Directory. A custom connector is added by a user through its URL and has an address that matches no listing.

**Who allows the origin?** With a Verified directory listing, the listing does. With a custom connector, the user does: Claude lists the origins declared for the view, asks the user to allow them, and loads a site only after the user allows its origin in a conversation.

**What does the user see beforehand?** The request for a custom connector can include a warning that Anthropic hasn't reviewed the connector or the websites. The user can still allow the origins after reading it. Under a Verified listing that allows the origins, no such warning appears.

**Who can use it?** For custom connectors, embedded sites reach only a limited set of organizations, and not every conversation. Where the feature is unavailable, Claude blocks the origins whatever the user allows, usually doesn't ask at all, and opens the view without the site.

**Choosing.** If users should reach the site without that warning, you need a Verified listing that allows your origins. If you stay with a custom connector, expect the permission request where the feature is available, and keep a fallback in the view for conversations where it isn't.